A small podcast network produces show notes with self-hosted Claude Managed Agents on Docker Compose. Its only developer wants to confirm that a backup loads, and she is about to shut the stack down and paste her database user and name into a script.

Neither step is needed. Leave the stack running, go to its Compose directory, and run one command that creates a second database and loads the backup into it:

```bash
docker compose exec -T postgres sh -c 'psql -U "$POSTGRES_USER" -d postgres \
    -c "DROP DATABASE IF EXISTS ${POSTGRES_DB}_restored" -c "CREATE DATABASE ${POSTGRES_DB}_restored"' \
  && age -d -i cma-backup.agekey cma_server-<old-version>.dump.age \
  | docker compose exec -T postgres sh -c 'pg_restore -U "$POSTGRES_USER" -d "${POSTGRES_DB}_restored" --no-owner --exit-on-error'
```

Replace the backup file and key file with your own paths. Keep `$POSTGRES_USER` and `$POSTGRES_DB` exactly as written, since the container sets their values.